`phase-2-planning/` holds phase 2 of Anthropic's How We Claude Code workshop in anthropics/cwc-workshops. This phase takes the product spec from phase 1, which describes a bill-splitting app, and produces four divergent visual design directions for it. Each direction is rendered as static HTML mockups so that the four can be compared side by side.